The developer of a meal planning chatbot on Claude Haiku 4.5 wrote a helper function that removes Claude's earlier reasoning from the history before each new user message, hoping to save room for recipes and preferences.

On this model the helper is unnecessary. When thinking is enabled, Claude generates thinking blocks in each turn's output. On all Haiku models through Claude Haiku 4.5, Opus models before Claude Opus 4.5, and Sonnet models before Claude Sonnet 4.6, the Claude API automatically strips previous thinking blocks from the conversation history when they are passed back. They are not carried forward as input tokens, which preserves capacity in the context window (the text Claude can reference) for conversation content.

She can delete the helper and pass the blocks back. The default differs on Claude Haiku 5.5, which keeps previous thinking blocks.